**Processor-paid contractors and the 1099-K question**

A contractor paid through a payment processor may receive a 1099-K from it, which raises the question of whether the business also owes that contractor a 1099-NEC. That decision is left to the accountant. To support it, PayPal "Goods & Services" payments sent and Stripe transfers or payouts to outside parties are gathered and then marked separately from other payments. PayPal sends its own 1099-K to contractors above the threshold, and Stripe carries the same caveat. These instructions belong to the 1099 prep mode of the `tax-season-organizer` skill in Anthropic's small-business plugin.